While circulating during work time, a first-grade teacher sees two children write different equations for the same story problem. She has seconds to decide whether one needs correcting.

Math plans written under the `k12-lesson-plan-creation` skill, from Anthropic's k12-teacher-skills repository, prepare her for that moment in the Explore phase of the lesson sequence. The skill's math guidance calls for 3 or more look-fors there. Each look-for names the student response, why it matters and what to do with it.

An extra rule covers her exact situation. If the anchor task, the task that the teacher launches and that opens the student page, admits more than one correct response or equation, one look-for must say so explicitly. The stated purpose is that the teacher accepts all of them.